A hospital network's security lead has been asked a question by the board that she cannot answer from memory: which of the organization's files are sensitive, where are they stored, and which people can open them? Cyera builds a product for that kind of question. Its AI security platform finds an enterprise's data and classifies it, producing a map of three things: what is sensitive, where it lives, and who can access it. Those three dimensions match the three parts of the board's question. Cyera is also the subject of a customer Q&A published on Anthropic's Claude site, in which Joe Tustin, Principal Technologist for Applied AI, and Steve Klementowski, VP of AI, describe how the company uses Claude internally.